**Fast mode looks like a match for our long Claude API outputs, but it costs extra. Do I lead with it, or quietly cut it from the options doc?**

Neither. Fast mode gives faster output at a higher cost, and a paid lever that fits the workload keeps its line among the options. Hiding it is as wrong as pushing it.

Label the entry as costing more. Wherever your document states prices, give this lever's price too, taken from current Claude API pricing information and not from memory. If it exceeds the cost limit for the work, describe it as "above your cost limit" and leave it listed. Treat other paid levers the same way, including pre-warming, a longer cache duration, keep-alives and a larger model.